Shell variables win over `.env` on a Docker Compose install of self-hosted Claude Managed Agents. A gateway address or credential written in `.env` is therefore overridden if your shell also has a value for that variable. When the server reaches a model gateway through the default `anthropic` provider, keep the address and credential in `.env` only, and start every `docker compose` command with this text:

```bash
env -u ANTHROPIC_BASE_URL -u ANTHROPIC_API_KEY -u ANTHROPIC_AUTH_TOKEN
```